**Making document agents selectable at the top level**

For the top-level retriever to choose among city agents, each agent is attached to a node with a short description. In the Claude Cookbook's multi-document agents notebook (March 2, 2024), that description is a string called `wiki_summary`. It recommends the index for looking up specific facts about that city and advises against it for analyzing multiple cities. The Python code joins the description, the title and the agent in `IndexNode(text=wiki_summary, index_id=wiki_title, obj=agents[wiki_title])`, using the LlamaIndex `IndexNode` class imported from `llama_index.core.schema`.